To write a commit and open a pull request, Claude is given three pieces of repository state: the current status, the staged and unstaged changes, and the current branch name. In Anthropic's commit-commands plugin these come from inline shell commands, a syntax that puts `!` before a backtick-wrapped command:

```
!`git status`
!`git diff HEAD`
!`git branch --show-current`
```

The first gives the status, the second the diff and the third the branch. They sit under the Context heading of the `/commit-push-pr` command file.